Translators using a subtitle-localization service complain that the app freezes. Claude translates a whole film's subtitles and passes them as one argument to a custom `save_subtitles` tool. Although the response is streamed, the screen shows nothing until the end, so the developer has added a fake progress bar.

Eager input streaming in the Claude API addresses this silence. By default, the API buffers and validates each tool-input parameter before sending any of it. Adding `"eager_input_streaming": true` to the `save_subtitles` definition turns buffering off for that one tool, and fragments stream as Claude generates them.

The price is the API's validation guarantee for that tool's input, so the app must be able to handle invalid JSON. On Claude Opus 5.6 and Claude Sonnet 5.6, a tool that also sets `strict: true` is still checked, and its input can arrive all at once at the end.